**Hi all, total beginner. I've got the URL and headers for Claude sorted, but I'm staring at an empty JSON object. Which fields go in there?**

Anthropic's basic cURL example for the Claude Messages API fills in three fields. `model` names the model, `claude-opus-5-6`. `max_tokens` is set to 16000. `messages` is an array, and for a single question it holds one object with a `role` of `"user"` and the question as a plain string in `content`:

```json
{
  "model": "claude-opus-5-6",
  "max_tokens": 16000,
  "messages": [
    {"role": "user", "content": "What is the capital of France?"}
  ]
}
```

Keep the square brackets even with just one message, since `messages` is an array. Pass the whole object to cURL with `-d`.